"Run Deployment Now" is the name of an endpoint in the beta Deployments API of the Claude API. It is a POST request to the path of one deployment followed by `/run`, with `{deployment_id}` replaced by the identifier of the deployment to run. It sits beside the API's other action endpoints, `/archive`, `/pause` and `/unpause`.

```http
POST /v1/deployments/{deployment_id}/run
```